A consultant has just installed Claude Desktop on his Ubuntu machine to test it with a client's endpoint. All he sees is a login screen, and he is about to create an account in the hope that the provider settings appear afterwards.

For single-machine setup of Claude Desktop on third-party (3P), he should neither sign in nor create an Anthropic account. The settings live in the in-app configuration window, reachable from the login screen:

1. Launch the app.
2. Choose **Help → Troubleshooting → Enable Developer Mode**.
3. Choose **Developer → Configure Third-Party Inference…**.

On Windows and on Linux, where Claude Desktop is in beta, these menus are inside the application menu ☰ in the top-left of the login screen. On macOS they are in the menu bar. The window that opens accepts the provider, endpoint and credential values.